Owen, an IT administrator at a brokerage, has cloned a repository of finance agents and needs to find two things: the plugins written by data vendors, and the tooling for rolling out an add-in to Microsoft 365 users.

In anthropics/financial-services (Claude for Financial Services), the vendor plugins sit in `plugins/partner-built/`, which holds partner-authored plugins from LSEG and S&P Global. Its two siblings are `plugins/agent-plugins/`, with one self-contained plugin per named agent, and `plugins/vertical-plugins/`, with skill and command bundles by vertical plus MCP (Model Context Protocol) connectors.

His second item is a top-level directory, `claude-for-msft-365-install/`, which holds admin tooling to provision the Claude Microsoft 365 add-in. If he later needs the helper scripts, `scripts/` contains five:

```
deploy-managed-agent.sh
check.py
validate.py
orchestrate.py
sync-agent-skills.py
```